Claude Enterprise became the company-wide plan at Deepgram through a hard cutover in mid-2026. The deployment uses SSO, centrally managed retention and tool permissions, and organization-scoped allowlists for MCP (Model Context Protocol), and accounts for new hires are auto-issued before day one. Deepgram handles customer data under HIPAA, SOC 2, GDPR, PCI-DSS and CCPA, so it requires Enterprise licenses where training is off by default and users cannot change that setting.